Placing in the top 3 on every task-specific evaluation, without a single exception, was something unique to one model in a code security company's benchmarks. The company designs these evals itself to find the best LLM for each of many security tasks. Anthropic's case study of Semgrep identifies that consistently top-three model as Claude, and Claude 3.7 Sonnet is the version it mentions by name in describing Semgrep's evaluation results.